At a hotel group, the concierge chat begins in the front-desk team's service and passes to the spa team's service when a guest asks about treatments. Each team has its own workspace on Claude Platform, and the server-held conversation goes missing at every handoff.

Message threads, a beta feature of the Claude Messages API (header `message-threads-2026-08-12`), can fail this way. A continue request from a different organization, workspace, user or service account than the one that created the thread returns a 404 with `error.details.error_code: "thread_not_found"`, with no reason given.

The rule is one API key and one workspace for the whole thread, and on Claude Platform on AWS one IAM role or user. The group can route all turns of a chat through the same credentials, or have the spa service send the full conversation in a new `"thread": {"type": "create"}` request.